Two requirements fall on the meeting host and one on the current user. The host needs a Pro, Business, Education or Enterprise account and a license for live streaming, and the user running the app needs raw live streaming permission. Meeting one or two of them is not enough, because the Windows guide in the Zoom plugin for Claude requires all three before an app can use Raw Streaming in the Zoom Meeting SDK.